**`ANTHROPIC_API_KEY` and the API key options under API version `2026-10-21`**

`ANTHROPIC_API_KEY`, the environment variable that supplies a Claude API key, is sent as `Authorization: Bearer <key>` by the Anthropic SDK releases for API version `2026-10-21`. The in-code options behave the same way: `api_key` in Python and Ruby, `apiKey` in TypeScript, Java and PHP, `ApiKey` in C#, and `option.WithAPIKey` in Go. Java's `anthropic.apiKey` system property is covered too. The auth token option already uses `Authorization`; it is named `auth_token` in Python and Ruby, `authToken` in TypeScript, Java and PHP, and `AuthToken` in C#.